A second-wait limit belongs in the first decision rule of a measured latency search, the staged eval comparison of many latency changes to a Claude API workload. That rule names the wait being optimized and its percentile. When the user also watches another wait and has a limit for it, the limit is written into the same rule before any comparison. Whether a configuration respects it is decided by the same test that is used for the quality bar.